**Q: I look after the cluster that hosts our Claude Enterprise MCP tunnel, so I figured I could generate its next connect token myself. What do I click?**

A: Creating the token is an Owner's task, meaning someone with the Owner or Primary Owner role. If that isn't you, ask one of them to go to **Organization settings > Tunnels** in claude.ai (https://claude.ai/admin-settings/tunnels), open the tunnel's page, and create a token under **Connect tokens**. Every token needs a name of its own, so have the Owner include the date in it. Your part begins when you receive the token: you switch each install so that its tunnel client starts with the new one.